**We're about to patch an old system message whose `tool_addition` block defined a custom `wait` tool. Any side effects or extra steps?**

Expect a few. In the Claude Messages API, that custom tool replaced the wait tool, and fixing it means editing the `system` message that holds the block. If you already sent that message, the edit invalidates the prompt cache from that point on, and it can fail the prefix check for thinking blocks that come later.

Two more steps may apply. When a `tool_removal` block also withdrew the wait tool, add it back with a `tool_addition` block whose `tool` is `{"type": "tool_reference", "name": "wait"}`. When the conversation is on a message thread, replay it in a new create request after making the edit.